A slide deck built in a conversation and a design made in the retired standalone app at claude.ai/design can sit under different keys on Claude Enterprise. The deck is artifact content, which an organization's own key encrypts in conversations and in the **Artifacts** tab. Claude Docs, Claude Data, Claude Motion, Claude Sheets, Claude Whiteboards, Claude Design and design systems (beta) join Claude Slides in that group. Standalone app data might fall outside the key. The feature behind this is customer-managed encryption keys (CMEK).